Six account executives report to Hannah, and all of them use Claude to draft emails, proposals and posts. One person's messages are chatty, another's are stiff, and a prospect who hears from two of them might think they work at different companies. The team has no shared writing guidelines.

The Brand Voice plugin's listing in the Claude marketplace describes this situation directly: a marketing or sales team generates content with Claude, and without shared guidelines every person's output sounds different. The listing says Brand Voice gives everyone on the team the same guardrails, so that AI-generated content is consistent regardless of who is prompting. In practice, the plugin's `/generate-guidelines` command produces brand voice guidelines, and its `/enforce-voice` command applies brand guidelines when content is created.